**Giving an AI application context about a database with MCP**

An AI application working with a database can use a way to run queries, a description of the schema, and examples of how to use the query functions. A single Model Context Protocol (MCP) server can supply all of these. The queries are exposed as tools, the schema as a resource, and the few-shot examples as a prompt, so the server uses each of MCP's three core server primitives.